Spending the most tokens is seldom the best deal on Claude Opus 4.7. The top setting, `max`, usually raises cost significantly while improving quality only a little, and it can make the model overthink some structured-output or less intelligence-sensitive tasks, so it belongs to frontier problems. An ordinary workflow gets good results for less at `medium`. An advanced use case often finds its best trade between quality and token efficiency at `high`. The Messages API accepts each of these through the effort parameter, `output_config.effort`.